For the third time this morning, a backend developer named Ravi has retried his Slack direct message (DM) to Claude and received the same reply: "I couldn't find a Claude Code environment for your account. Set one up at claude.ai/code and try again."

With Claude Tag, Anthropic's Claude agent in Slack, mentioning Claude again usually clears this error. When it keeps happening, the environment that Ravi's account is set to use may no longer be available. One-to-one DMs run on his own claude.ai account, so he checks the environment himself at `claude.ai/code`.

The route is different outside DMs. If a Slack channel shows session-start failures that mention an environment, Ravi sends that problem to his Claude admin. That person manages the organization's Claude account at claude.ai and is often someone other than the Slack administrator.